**I'm building a per-thread dashboard for Managed Agents. What does a thread's `usage` contain, and why is it sometimes null?**

In the Claude API's beta Managed Agents sessions, a session thread's `usage` is cumulative and stays null until the thread first transitions to idle. After that it can include these optional fields:

- `input_tokens` and `output_tokens`, totals across all turns
- `cache_read_input_tokens`, tokens read from the prompt cache
- `cache_creation`, tokens used to create cache entries, broken down by cache TTL
- `list_cost`, absent until cost tracking is available for the thread
- `server_tool_use`, absent until server-tool tracking is available for the thread
- `active_seconds`

`active_seconds` equals `stats.active_seconds`. It is repeated so that `usage` carries every quantity the thread's cost is priced on.